**When the CA is yours to generate and register**

Copying a tunnel token out of the Claude Console, producing your own CA and server certificate, then registering that CA back in the Console: these steps fall to you once programmatic access is skipped. Nothing creates the tunnel automatically on this path, so it must exist in the Console first. For MCP tunnels on Claude Platform, currently a research preview, this path is called manual provisioning.